`finalMessage()` is a method on the stream object that `client.messages.stream()` returns in the Anthropic TypeScript SDK. Awaiting it yields the complete `Anthropic.Message` object, even though the Claude response arrived as a stream of events.

```typescript
const stream = client.messages.stream({
  model: "claude-opus-5-6",
  max_tokens: 64000,
  messages: [{ role: "user", content: "Hello" }],
});

for await (const event of stream) {
  // Process events...
}

const finalMessage = await stream.finalMessage();
console.log(`Tokens used: ${finalMessage.usage.output_tokens}`);
```

Here the finished message supplies the output token count through `usage.output_tokens`.